**I've finished "AI roles as Delegation outcomes" in Claude Academy's AI Fluency for creative work course. The quiz is next, right?**

Not quite, because one lesson remains. In "AI Fluency for creative work", the section "Putting it all together" contains two lessons: "AI roles as Delegation outcomes" and then a lesson that is also titled "Putting it all together". The section and its second lesson share the same name, which makes that lesson easy to overlook in the outline. The lesson "Putting it all together" is the last one before the course quiz, and the quiz page on Claude Academy shows it as the previous lesson. After it, you reach the 6-minute course quiz.